**I assumed I'd hand Claude a Python function object as a tool. The Cookbook vision example doesn't seem to do that. What does a custom tool definition actually look like?**

In the Claude Cookbook's "Using vision with tools" recipe, a custom tool for the Claude API is a plain Python dictionary, not a function. It has three keys: `name`, `description` and `input_schema`. The schema sets `"type": "object"`, maps each field under `properties` to a `type` and a `description`, and names mandatory fields in a `required` list. Here is the recipe's tool trimmed to a single field:

```python
nutrition_tool = {
    "name": "print_nutrition_info",
    "description": "Extracts nutrition information from an image of a nutrition label",
    "input_schema": {
        "type": "object",
        "properties": {
            "calories": {"type": "integer", "description": "The number of calories per serving"},
        },
        "required": ["calories"],
    },
}
```

The full version carries five fields in the same form.